**Highlighting tables in a PDF report using Claude's boxes**

An application that draws highlights over tables in a PDF needs to know the pixel dimensions behind Claude's coordinates. It gets that knowledge by rendering each page to an image itself, shrinking the image beforehand to the size Claude processes, and uploading the result, so the returned boxes fit the image it holds. Sending the document directly gives up that control: pages are rasterized server-side at sizes the developer cannot set, and coordinates cannot be placed reliably on the page. That direct route is the Claude API's PDF support.